A procurement manager at a logistics firm has been handed a vendor name by her analytics team and wants to know what the company sells and who already relies on it before she books a call. The vendor is Matillion, a large software company based in Europe. Its product is a data integration platform that helps data teams build and manage pipelines for AI and analytics. According to Anthropic's Matillion case study, thousands of enterprises use Matillion, among them Cisco, London Stock Exchange Group and Slack. They use it for three kinds of work: insights, operational analytics and machine learning applications. She can compare those three uses with what her own analytics team wants and see whether the platform covers the same ground.